# Worked example: re-estimating tokens for Claude Haiku 5.5

A team runs an extraction job on Claude Haiku 4.5 through the Claude API and wants a new token estimate for Claude Haiku 5.5. Its prompt measures 2,000 tokens on the older model.

**Tokenizer.** Claude Haiku 5.5 shares the newer tokenizer of Claude 4.7 and later models, under which identical text counts as approximately 30 percent more tokens than on Claude Haiku 4.5. The rough estimate is 2,000 × 1.3 = 2,600 tokens. The exact increase varies with content, so the team recounts the real prompt, then revisits its `max_tokens` value and its cost estimates.

**Caching.** At 2,000 tokens the prompt was under Claude Haiku 4.5's minimum cacheable length of 4,096. The minimum on Claude Haiku 5.5 is 512 tokens, so a prompt of about 2,600 tokens is cached when it sets `cache_control`.

**Follow-up turns.** Some jobs continue over several turns. Multiplying by 1.3 understates their input, because Claude Haiku 5.5 keeps the thinking blocks of every earlier assistant turn in context as input tokens. Claude Haiku 4.5 kept those of the latest turn only. The team can apply thinking block clearing to remove older blocks.

**Large documents.** A document of 300k tokens would exceed the 200k context window of Claude Haiku 4.5, but it fits within the 1M token window of Claude Haiku 5.5. Maximum output also rises, from 64k to 128k tokens. The estimate for such jobs has to use long context pricing, since long prompts are billed at higher prices.